CLAUDE.md, the file that gives Claude Code a team's conventions, commands, architecture and frequent mistakes, has no prerequisites. The infrastructure for setting it up comes to three items: a repo, an installation of Claude Code, and one engineer who knows the codebase well. A team that has those three can begin right away.